**`ANTHROPIC_FOUNDRY_RESOURCE` and `ANTHROPIC_FOUNDRY_BASE_URL` in Claude Code**

`ANTHROPIC_FOUNDRY_RESOURCE` identifies a Microsoft Foundry resource to Claude Code by its name alone, such as `my-resource`. Claude Code refuses a URL or a host name in this variable. It is required whenever `ANTHROPIC_FOUNDRY_BASE_URL` is not set. That second variable is the alternative, and it takes the resource's full base URL, for example `https://my-resource.services.ai.azure.com/anthropic`. Using the resource name looks like this:

```bash
export ANTHROPIC_FOUNDRY_RESOURCE="my-resource"
```